**Q: Claude Code says "Routines are off for your organization." That doesn't sound like a login issue. What kind of error is it?**

It's classed as an authentication error anyway, and several other messages that don't look like sign-in failures are grouped with it. Claude Code puts `Scheduled tasks are off for your organization` and `Routines are off for your organization` in that category, along with two about organization settings, `Your organization's settings need an update` and `Couldn't load your organization's settings. Check your connection`. The prompt `Restart Claude Code to finish signing in` belongs there as well. If you see any of these five, look under authentication rather than under server errors or usage limits.